Choosing a model with in-call refusal retries in mind leaves ten candidates on the Messages API. By ID they are `claude-sonnet-5-5`, `claude-sonnet-5-6`, `claude-opus-5`, `claude-opus-5-5`, `claude-opus-5-6`, `claude-fable-5`, `claude-fable-5-1`, `claude-fable-5-2`, `claude-mythos-5-1` and `claude-mythos-5-2`. Each is supported by server-side fallback, the beta feature that sends a declined request to another model, on the Claude API and on Claude Models on Google Cloud (Anthropic managed). For a model that isn't listed, client-side fallback is the alternative.